To trim the bill, the maintainer of a database-migration agent on Claude Fable 5.2 plans a cleanup job that deletes expired one-turn notes from long transcripts. The notes are turn-scoped system messages, sent with the Claude API beta `mid-conversation-system-clear-at-2026-08-21`:

```json
{"role": "system", "clear_at": "next_user_message", "content": "The staging database is read-only."}
```

The cleanup would save nothing. Once cleared, such a message renders nothing and costs no input tokens. Deleting it would do harm, though. Fable 5.2 has preserved thinking: each `thinking` block's `signature` records every message before the block, and a cleared message is still part of that record. Removing one makes later blocks fail the check, so the reasoning after that point is lost (`drop_block`) or the request fails (`error`). Every earlier copy stays where it is, byte for byte, on every later request.